**`mcp_server` on tool and permission hook inputs**

`mcp_server` is an optional hook input field of type `McpServerProvenance` in the TypeScript Agent SDK. It is present when the tool comes from an MCP (Model Context Protocol) server. Five inputs carry it: those for `PreToolUse`, `PostToolUse`, `PostToolUseFailure`, `PermissionRequest` and `PermissionDenied`. The field requires Agent SDK v0.3.274 or later.

```typescript
function logProvenance(input: PreToolUseHookInput) {
  if (input.mcp_server) {
    console.log(input.tool_name, input.mcp_server);
  }
}
```